# How to let users chat while a Managed Agents tool call is still open (Python)

In a Claude Managed Agents session created with `async_tools={"type": "enabled"}`, you can leave the chat box active when the session idles with the stop reason `requires_action`, which means a call needs your answer.

**1. Send the message as usual.** The API accepts a `user.message` in this state, and a `system.message` may follow it in the same request.

```python
message = {
    "type": "user.message",
    "content": [{"type": "text", "text": "Report your progress so far."}],
}
client.beta.sessions.events.send(session.id, events=[message])
```

**2. Keep the pending call on screen.** Except after some stops, the message neither answers nor cancels the call, so your client still owes its confirmation or result.

**3. Don't block the interface on a reply.** The agent might respond before the open calls finish or after. The reply might be held until a script (started by the agent to make tool calls) produces output, or it might never show up as an `agent.message`. Text in a response that also starts a script or waits for one may have no such event. Explicitly asking for a report, as above, makes one more likely while scripts are open.

**4. Handle the 400s that remain.** At `requires_action`, rejected requests include a `user.define_outcome` and a request that combines a `user.message` with a `user.interrupt`. A `user.message` also gets a 400 when the session is at its budget.

**5. Set expectations for outcomes.** If the session has an outcome, its evaluation doesn't begin until no script is open or a stop ends the turn, so show it as pending during that time.